A paralegal newly assigned to a bank's litigation team opens the working folder and wants to know which file holds the department's general policies, which lists all cases, and where one case's story is kept.

In the `litigation-legal` plugin from Anthropic's claude-for-legal repository, `CLAUDE.md` holds the house practice profile: risk, landscape and style. The portfolio ledger is `matters/_log.yaml`, with one entry per matter. Each matter then has its own folder, named by its slug:

```
matters/[matter-slug]/matter.md
matters/[matter-slug]/history.md
matters/[matter-slug]/chronology.md
matters/[matter-slug]/legal-hold-v[N].docx
```

`matter.md` records the matter-specific intake, theory and posture. `history.md` is an append-only event log, so a correction goes in as a new entry rather than an edit. `chronology.md` is the advocacy-facing timeline, made on demand. The `legal-hold-v[N].docx` files are hold notices for issue, refresh and release.